Before redirecting a customer to Anthropic, the backend of a physical-security audit app runs a regular expression over the address. It insists on a path of `/enroll` and a query parameter named `enrollment_token`, and it rejects anything else.

The address is a Verification Portal enrollment link, created on the Claude API for the customer's user profile. A response looks like this:

```json
{
  "type": "user_profile_action_url",
  "url": "https://portal.anthropic.com/enroll?enrollment_token=...",
  "expires_at": "2026-03-15T11:00:00Z"
}
```

The pattern matches this example, but the format of `url` can change, and the check would then turn away valid links. Code should not parse the URL, and it should never assemble one from parts. The developer can delete the expression and pass `url` to the customer exactly as returned. When the app needs to know the deadline, `expires_at` holds it.